Routine progress narration from a Claude Fable 5 agent is typically covered adequately by the summaries that the model writes itself. Other content has to reach the user unaltered before the task is over: code that the agent generated, a message that it drafted, a status report with exact figures, or an answer to something the user asked while the loop was running. That second category is what justifies a `send_to_user` tool, whose input the application shows verbatim mid-task. Filling it with commentary or internal reasoning undoes the reason for having it.